**Where live progress views get counted**

A podcast-editing service shows customers a live feed of what its automated show-notes writer is doing. The engineer sizing the launch has tallied lookups and history listings, but is unsure which column the live connections belong in.

The writer runs on Claude Managed Agents, a beta feature, and the live feed uses the session event stream. Stream is a read operation there, grouped with retrieve and list. Read endpoints are limited to 1,200 requests per minute for each organization, so requests that open a stream go in the read column beside the lookups and listings. They do not belong under the separate limit of 300 requests per minute for create endpoints.

A plan with 400 stream requests, 500 retrieves, and 200 list calls in a minute totals 1,100 and stays under 1,200. Organization-level spend limits and usage-tier rate limits still apply.